**Reusing a server-defined prompt calls for your own MCP client (Python)**

The `mcp_servers` parameter suits remote servers where only tool support is needed. For a prompt published by a Model Context Protocol (MCP) server, a Python application fetches it by name through its own session (`mcp_client`), converts each message to Claude API format, and sends the list with an `AsyncAnthropic()` client.

```python
from anthropic.lib.tools.mcp import mcp_message

prompt = await mcp_client.get_prompt(name="my-prompt")
messages = [mcp_message(message) for message in prompt.messages]
response = await client.beta.messages.create(
    model="claude-opus-5-6",
    max_tokens=1024,
    messages=messages,
)
```

The Anthropic SDK helper doing the format change is `mcp_message`.